**Do my quick tools have to queue behind a slow one?**

*I've always blocked until a tool finished before replying to Claude. My test suite takes minutes, though, and listing packages is instant.*

With async tools on the Claude Messages API, on a model that supports them, neither call has to block. When Claude calls a slow tool such as `run_tests`, start the work in the background and reply at once with a running result, which is a `tool_result` marked as still in progress:

```python
{
    "type": "tool_result",
    "tool_use_id": tool_use_id,
    "content": f"Started the tests of {package}. They are still running.",
    "status": "running",
}
```

The final outcome goes to Claude afterward as a late result. A quick tool such as `list_packages` gets its final result immediately, even while the tests are still in progress.